**Wrapping generic tooling to build proofs locally**

Developers who prefer not to rely on server-computed proofs can build inclusion and consistency proofs for the Access Transparency transparency log (beta) on their own side, since the proof endpoints are merely a convenience. Choose a tlog-tiles client with ECDSA note key support. If it is generic, wrap it so that requests carry `x-api-key` and `anthropic-version`, plus the `organization_id` parameter when the key belongs to a parent organization. The data it computes from is the log's primary interface, the hash tiles.